**When an MCP task's state stops changing**

A Model Context Protocol client tracking a long-running operation through the Tasks extension needs to know the point after which nothing more will happen to the task. That point comes when the task has finished, has hit a JSON-RPC error, or has been cancelled. From then on the state stays fixed. These three outcomes correspond to the statuses `completed`, `failed`, and `cancelled`, which MCP Tasks calls terminal statuses.